**Use a different login** is the choice that starts the third of three paths in a full test of sign-up from your connector (beta) on the claude.ai test page. Path one is new sign-up: **Connect**, then **Continue with Claude**, with the same pages as on your test server. Path two follows a logout from your product: **Test again**, then **Continue with Claude**. For path three, log out again, click **Test again** and **Use a different login**, then click your login page's Claude sign-in button. Paths two and three should reach the account from path one.